Sensitivity label blocking (beta, Claude Enterprise plans) works in the Microsoft 365 connector only for labels that Microsoft reports, so a Microsoft 365 admin should check three areas. For files, turn on co-authoring for files with sensitivity labels and PDF support, plus video support if videos are labeled; otherwise SharePoint may report no label and Claude can read the file. For email, include emails in the Purview scope of each label to block on email. For Multi-Geo tenants, run this in each geo location:

```
Set-SPOTenant -EnableAIPIntegration $true
```